**Q: I already live in Claude Code all day. Is there a shortcut to have it set up a Managed Agents agent so I don't start from a blank file?**

Yes, Claude Code can do the setup for you. Enter this command in Claude Code:

```text
/claude-api managed-agents-onboard
```

The command is `/claude-api`, followed by the argument `managed-agents-onboard`. It sets up an agent for Claude Managed Agents, the beta feature in which an agent consists of a model, system prompt, tools, MCP servers, and skills. The manual route is still there if you prefer it: create an agent, set up an environment, start a session, and stream the responses yourself.